The Claude bash tool also covers system tasks, which the developer's application carries out in a bash session at Claude's request. Common examples check resources, manage processes and set up the environment:

```bash
df -h && free -m
ps aux | grep python
export PATH=$PATH:/new/path && echo $PATH
```

Because the application keeps one bash process alive across tool calls, an environment variable changed by the `export` line is still in effect for the next command.